Tomás took over a warehouse budget after the previous operations lead left without handover notes. The file has several tabs with formulas pointing in all directions, and he is afraid to edit a single number.

Claude for Excel, a sidebar available on all paid plans, suits this moment because it helps people understand workbooks they didn't build. Before changing anything, Tomás can open the sidebar and start with "Walk me through this workbook." A fuller version of the prompt asks for the connections as well:

```
Walk me through this workbook—what's on each tab and how do they connect?
```

Claude answers by mapping the data flow. It lays out which cells feed into which sheets, where the assumptions live, and how the totals roll up. With that map, Tomás knows what depends on what before he makes his first edit.